# Briefing: Spotify's engineering figures, as reported by Niklas Gustavsson

Niklas Gustavsson, Spotify's Chief Architect and VP of Engineering, gave the following numbers in an "Office Hours with Boris Cherny" interview. Cherny is the creator of Claude Code at Anthropic. All figures are Gustavsson's own and describe Spotify at the time of the conversation. A pull request (PR) is a proposed code change submitted for merging.

| Measure | Reported figure |
|---|---|
| Engineers | 2,900 |
| Production deployments | Something like 4,500 every day |
| Improvement in PR frequency | More than 75% |
| PRs attributed as AI-authored | 73% |
| Time from idea to production | About an hour |

**Qualifications on the AI metrics.** Gustavsson cited the two PR figures when asked how an organization of that size measures return on investment. The gain in PR frequency was one that he said Spotify could directly attribute to AI tooling. He introduced the 73% share with "I think by now."

**Qualifications on the one-hour figure.** A few years earlier, taking an idea into production had taken a Spotify developer weeks or months. The shorter time does not cover everything: "Not every idea ships in an hour," Gustavsson said, and many ideas need lots of exploration before they can ship.

**What the deployment count implies.** Gustavsson presented the daily total as a source of risk. With that many releases there are a lot of chances for something to go wrong, so he said Spotify needs good practices to ensure that whatever ships to production has the quality the company wants.